The `--dry-run` flag makes `ant apply`, the `ant` CLI command that syncs Claude API resources with repository files, print its plan and exit. No resource changes, and the lockfile `claude-lock.json` is not written, which makes it a fit for pull request jobs whose reviewers want to see what a merge would do.

```bash
ant apply --dry-run .
```

Treat the output as information only. The command exits with code 0 even for a blocked plan, so its exit status cannot serve as a gate.